# Case study: a timesheet with a varying number of entries

A small agency receives weekly timesheets as plain text. One week a contractor lists two tasks, and the next week six. The billing script needs each task as its own record. Structured outputs fit this job, because the Claude API accepts a JSON schema with the request and Claude's response conforms to it, giving code fields it can read.

The developer borrowed a pattern from invoice extraction. There, text lines such as `Invoice #12345`, `2 widgets at $150.00 each` and `Total: $500.00` follow the instruction "Extract invoice data from:" in one user message, and the Pydantic model supplies all names and types. Repeating rows are handled by a `LineItem` class (`description: str`, `quantity: float`, `unit_price: float`) that the `Invoice` class references as `line_items: list[LineItem]`.

Translated to timesheets with the Anthropic Python SDK, the pattern became:

```python
import anthropic
from pydantic import BaseModel


class Entry(BaseModel):
    task: str
    hours: float


class Timesheet(BaseModel):
    contractor: str
    entries: list[Entry]


client = anthropic.Anthropic()
sheet = """
Contractor: Dana Ortiz
Logo revisions, 3.5 hours
Client call, 1 hour
"""

response = client.messages.parse(
    model="claude-sonnet-5-6",
    max_tokens=4096,
    output_format=Timesheet,
    messages=[{"role": "user", "content": f"Extract timesheet data from: {sheet}"}],
)

print(response.parsed_output)
```

`Entry` never appears in the call. Only the parent class, `Timesheet`, is given to `output_format`, and the record class comes along through the list field.

The agency picked `claude-sonnet-5-6`. Its other Sonnet options with structured outputs were `claude-sonnet-5-5`, `claude-sonnet-5` and `claude-sonnet-4-6`. On the Haiku side, `claude-haiku-5-5` and `claude-haiku-4-5-20251001` support the feature.